**Two gateway setups compared: questions about newer models**

A self-hosted Claude Managed Agents server can have a gateway in its path in two ways, and they behave differently when a model is newer than the server's release.

*What are the two setups?*
In the first, `inference.provider` is `gateway`, and model calls go to a model gateway that you run. In the second, `inference.provider` is `anthropic`, the default, and the `ANTHROPIC_BASE_URL` variable names a gateway.

*What does the `gateway` provider need for a newer model?*
It needs the model added to `model_map`, which is the same step that every model requires under that provider.

*What does the `anthropic` provider need?*
Normally it needs nothing, since the server looks the model up in the provider's model list. A gateway named in `ANTHROPIC_BASE_URL` might not serve that list, though.

*How would I notice that?*
You try to save an agent that names the newer model, and the save fails with `model is not supported`. Under `anthropic` and `bedrock`, that message means the server hasn't found the model. An unreadable model list is one cause to check. The other, a model listed under a different ID, concerns Amazon Bedrock.

*Can I use the model if the gateway never serves the list?*
Yes. Add a model entry, which is an entry for that model in the server's settings, and the server can use the model without the list. Restart your servers after the change.

*Is there a field in the model entry that is easy to miss?*
Set `effort_default`. If you leave it out, the newer model can inherit the default effort level of an earlier model.